# Architecture Decision Record: One Shared Agent, Per-Session Differences

**Status:** accepted. **Platform:** Claude Managed Agents (beta, header `managed-agents-2026-04-01`).

**Context.** Several product teams use one market-research agent. They want different models and different lists of websites, and we want to avoid a new agent version for each request.

**Decision 1: model, prompt and skills vary at creation.** A team that prefers `claude-sonnet-5-5` over the agent's `claude-opus-5-5` gets it through agent configuration overrides passed when the session is created. The same applies to `system` and `skills`. No later session update can alter these values. An `inference_geo` pin follows the agent as saved, unless a `model` override at creation sets or clears it for that session.

**Decision 2: website lists vary during the session.** Domain filters (`allowed_domains` and `blocked_domains`) are per-tool web settings inside `agent.tools`. We update them while the session is `idle` and has no open workflow run, and they hold for the remainder of that session.

**Decision 3: every edit starts from a read.** An update to `tools` or `mcp_servers` is a full replacement. Our service must `GET` the session, adjust the array and `POST` all of it back, since posting only the changed tool would remove the others.

**Consequences.** Mid-session updates require no new agent version and never reach the underlying agent, which also goes for permission policy changes. One team's edits therefore cannot affect the shared agent. A filter that proves useful to everyone has to be applied to the agent separately.